Mei inherited a shared Claude Code configuration from a teammate who left the analytics group. One line in it carries a number meant to cap how much output came back from a task tool. She is on a recent Claude Code release and wonders whether she should raise that number.

The key is `taskOutputMaxChars`, and there is nothing left for it to tune. It sized the `TaskOutput` tool, and Claude Code removed the setting in v2.1.277 together with that tool.

On v2.1.277 or later, neither the key nor the tool is part of Claude Code, so the line is a leftover. The key's scope was any settings file, so Mei may find copies in `~/.claude/settings.json`, `.claude/settings.json`, `.claude/settings.local.json` or managed settings as she tidies up.